**Connecting Claude to Commerce Layer order, cart and return history**

Someone who wants Claude to work with an organization's Commerce Layer order, return or cart history can look in the Claude marketplace, where a plugin for this purpose is listed. Its page offers an "Add to Claude" action and summarizes the offering in one line: "Commerce Layer Metrics MCP server". The plugin goes by the name Commerce Layer Metrics.